A podcast research tool routes conversations among several Claude models, each with its own system prompt. Its developer heard that per-model prompts break preserved thinking and expected failures everywhere, yet some routes run clean on the Claude API.

Two cases explain it. The prefix check compares a replayed `thinking` block's conversation record with the conversation now being sent. It passes when the other model's blocks carry no conversation record, which was observed with Claude Opus 5. And a block that the current model cannot read is never prefix-checked: the model check runs first and drops it.

The break occurs when a model that runs the prefix check reads blocks from another model that runs it, as Claude Opus 5.5 does with Claude Sonnet 5.5's blocks. That pair needs the same `system` and `tools`. Other models can keep their own, unchanged across their turns.